A garden-design chatbot saves conversations in a database with two columns: who spoke and what they said. When a customer returns, the developer rebuilds the history from those columns, tidies the formatting of Claude's old replies and sends it all to the Claude API.

That storage format keeps too little for current Claude models. An assistant turn can include thinking blocks, which carry Claude's thinking, and each turn should go back into the history exactly as the API returned it, with those blocks unchanged. The history should also be append-only: new turns are added at the end and earlier ones stay as they are.

The developer should therefore store the complete assistant turn and replay it without cleanup. On models with preserved thinking, editing earlier messages invalidates every later thinking block, and the request can get a 400 error.